**Worked example: reordering from a site with a saved login in Claude**

Suppose Dana has an individual Claude account on the Max plan in the US. That matches the availability Anthropic gave on Dec 18, 2026, when its changelog announced saved logins for Claude's browser tasks: a beta, rolling out gradually to Pro, Max, and Ultra plans in the US. Assume the rollout has reached her account.

**First visit.** Dana asks Claude to place an order at an online shop. The browser task reaches the sign-in page, Dana signs in, and she selects "Save for next time." Saving once is the point of the feature, because on later visits Claude's cloud browser can sign in to that shop for her.

**Second visit.** She asks Claude to reorder from the same shop. A card appears asking her to let Claude sign in with the saved login, and she approves.

**Changing the setting.** Dana considers setting the shop login to "Always allow." With that setting, Claude could sign in without asking her in most cases. In exchange, Anthropic would hold the encryption key for that login and could open the password.

**A site that may not work.** Later she tries the same approach with her bank. It may fail, since some logins can't be saved, and many banks and single sign-on providers are among them.